**Reaching external services from a Slack channel**

For `@Claude` to use an outside service on behalf of a Slack channel, an admin sets up a connection for that channel, and the connection stores the service's credentials. Committing MCP server definitions to the repository is not a substitute. Claude Code users declare such servers in `.mcp.json`, and Claude Tag leaves that file unloaded whether or not it is checked in.